**Worked example: where the words in a policy-starter draft come from**

Suppose a lawyer runs the policy-starter skill, from the ai-governance-legal plugin in Anthropic's claude-for-legal repository:

```
/ai-governance-legal:policy-starter "we need an AI policy for our 30-lawyer firm"
```

The draft draws on two inputs, and a layer of flags is added on top.

**The firm's own practice profile.** Six headings in this file drive the draft: `## Company profile`, `## Use case registry`, `## AI policy commitments`, `## Vendor AI governance`, `## Governance team and escalation` and `## Who's using this`. The first gives the AI role (Builder, Deployer or Both), regulatory footprint, external commitments and practice setting. The last records a lawyer or non-lawyer role, which governs the header and the "adopt this" framing.

**Published material.** After the scope interview, Claude is told to run a web search for current model policies and guidance relevant to the deployment context, here a law firm. The search list names the ABA, state bars, ILTA, CLOC, NIST, peer-firm or peer-company policies, current state AI laws, the EU AI Act, and sector regulators as applicable. Policy language is not to be invented. Claude is to read the ABA AI Toolkit, state bar guidance, ILTA's model policy, CLOC's templates and public peer policies, cite what each says, and adapt it.

**The flags.** If a drafted section names a tool, sets a threshold, defines a disclosure trigger or states an enforcement consequence, that line gets a `[review]` flag, as does every other choice point and judgment call. Each section ends with `[review]` open questions for the reviewing attorney.